**I read that removing a service account from a workspace always returns 200, even on repeats. Why am I seeing a 400 on an old workspace?**

Check whether that workspace is archived. The Claude API's Delete Service Account Workspace Member endpoint (`DELETE /v1/organizations/workspaces/{workspace_id}/service_accounts/{service_account_id}`) returns HTTP 400 when the target workspace is archived.

What you read is only partly right. Removal is idempotent, so a membership that was already removed returns 200, and a DELETE against the implicit default-workspace membership also returns 200 as a no-op. That is not a promise of 200 in every case: archived workspaces are a stated exception, and general HTTP errors can occur too. A script that loops over many workspaces should skip archived ones or expect the 400.